**Reading Claude Code replies on a phone as they are written**

Someone following a Claude Code session from a phone or a browser could watch a reply arrive progressively once release 2.1.326 shipped on November 16, 2026. Sessions running in VS Code, in Claude Desktop, or through the `claude remote-control` command all received this live delivery. The feature that was improved to stream the text is called Remote Control.